# Worked example: assigning buckets by region

A team uses Claude on Google Cloud's Agent Platform from project `123456789012`. It sends requests to the US multi-region endpoint, to the regional endpoint of a location whose name starts with `europe-`, and to the `asia-southeast1` regional endpoint. It wants its own Cloud Storage buckets in place through `storage`, the customer-owned storage control of the Claude API beta endpoint Update Google-Managed Project Data Controls.

**Step 1: map endpoints to region codes.** The Google endpoint that receives a request determines its region. The US multi-region endpoint, like the regional endpoint of any `us-` location, is `us`. The `europe-` location, like the EU multi-region endpoint, is `eu`. The `asia-southeast1` endpoint is `sg`. The team does not use the global endpoint, which counts as `global` wherever Google serves the request. Anthropic may add regions.

**Step 2: count buckets.** One bucket can serve only one region, so three regions take three buckets.

**Step 3: write the body.** Each entry gives `bucket_name`, the Cloud Storage name, and `project_number`, a decimal string for the project that holds the bucket.

```json
{
  "storage": {
    "type": "enabled",
    "buckets": {
      "us": {"project_number": "123456789012", "bucket_name": "team-us"},
      "eu": {"project_number": "123456789012", "bucket_name": "team-eu"},
      "sg": {"project_number": "123456789012", "bucket_name": "team-sg"}
    }
  }
}
```

**Step 4: read any failure.** If the control does not take one of these region codes from this organization, the response is HTTP 400 with `region_not_supported`. If a bucket sits in a project that the organization has not proved it owns, the response is HTTP 400 with `gcp_project_not_verified`. Both messages name the field. If `team-eu` is already in use or was recently, HTTP 409 with `storage_in_use` means that a different bucket is needed.